**What the 1.48 second figure measured**

1.48 seconds passed between starting the request to `claude-haiku-5-5` (with `output_config={"effort": "low"}`) and receiving the first chunk of speech in the sample run of the Claude Cookbook's ElevenLabs voice assistant notebook, published November 24, 2025. That run streamed Claude's reply in Python and handed each completed sentence to the ElevenLabs model `eleven_turbo_v2_5`. The figure is the result of that one sample run, and the notebook printed it under the label "Time to first audio".